A research computing specialist at a cancer center is asked how Claude could talk to Synapse for the center's analysts. He wants to know which mechanism the link uses before he tells them where to look.

The Synapse.org integration by Sage Bionetworks depends on Claude's ability to use remote connectors, so it is set up as a connector. An individual analyst opens Synapse.org in the connectors directory, connects it to Claude and authenticates with a Synapse.org account. On Team and Enterprise plans, an Organization Owner adds it for the team under Organization settings > Connectors. If the specialist wants technical details, or more on who can access the integration, Synapse's MCP Server Documentation is where those are kept.